Alexander Bricken's article "Don't let infrastructure slow down your agent build," published by Anthropic, gives a three-part definition of a production-ready agent. First, the agent reaches systems through one governed route. Second, it records a transcript of every run. Third, it has quality results from evals (tests of the agent's work) on realistic business data. An agent counts as production-ready under this definition when all three conditions hold.